**Profile in three voices: Pratham on AI, teachers and credentials**

Pratham, the education nonprofit founded in India, came to AI with a record of tested methods. A Claude customer case study states that more than 10 randomized controlled trials, among them studies by MIT's J-PAL, have validated its approach, and that the World Bank has named the Pratham method one of the best investments in education. Three of its people explain the thinking behind the Anytime Testing Machine (ATM), Pratham's Claude-powered system for grading practice exams and giving feedback.

**Sravana Chandra, AI Lead.** The ATM is designed so that teachers review AI-generated feedback, and can refine it, before students see it. "Teachers feel empowered because they remain the final evaluators who validate AI feedback before it reaches the student," Chandra noted. Teachers themselves report that automating the grading frees time for targeted instruction. The design reflects Pratham's conviction that AI in the classroom makes the teacher's role more important.

**Nishant Baghel, Director of Technology Innovations.** "Human agency is something we focus on," Baghel says. "Instead of asking what AI can do without teachers, we ask: how can AI help our teachers and students exactly where they're stuck?"

**Madhav Chavan, co-founder.** "AI tools like Claude give us a way to reimagine learning for students who do not have access to advanced educational resources," Chavan said. He added that the ATM "will help children verify and authenticate their knowledge beyond the textbooks." His larger ambition is a system in which students can eventually be tested on any topic, not just the curriculum, and receive a credential for what they know.